The Anthropic-side proxy for MCP tool calls in Claude Managed Agents (beta) sits between the session's sandbox and each connected MCP server. When the agent calls a tool that the server exposes, the call is routed through this proxy, which fetches the credential from the vault (the store of credentials that Anthropic manages for you) and adds it to the outbound request. The MCP token is never placed in the sandbox.